`organization_id` is listed as an optional query parameter of the Claude API's Get Connector endpoint, `GET /v1/organizations/connectors/{connector_id}`, but one case makes it mandatory: a key with no organization of its own must always pass it. The value is the organization's UUID or its `org_`-prefixed ID. Get Connector is part of the beta Connectors API, which is for Claude Enterprise organizations only and is not available to Claude Platform (Claude Console) organizations or to organizations with HIPAA readiness enabled.